**`bigquery-skill/`: a domain-organized Agent Skill**

`bigquery-skill/` is an example Agent Skill, a directory of instructions and files for Claude, whose content is split by domain. Its `SKILL.md` provides overview and navigation. A `reference/` directory holds one file per domain:

* `finance.md`: revenue, billing metrics
* `sales.md`: opportunities, pipeline
* `product.md`: API usage, features
* `marketing.md`: campaigns, attribution

Within `SKILL.md`, every dataset gets a one-line summary and a link to its file:

```markdown
**Finance**: Revenue, ARR, billing → See [reference/finance.md](reference/finance.md)
```